It is the busiest week of the year for a florist using Samuel's order-reply assistant, and the florist's Claude credits have run out. Its requests are being refused with a 402 error, and Samuel must decide whether the replies stop.

Linked billing (beta), where a customer links its Claude Console organization and Anthropic bills it directly, leaves that decision to the platform. Samuel can pause the feature until the florist acts by checking its limits and billing in the Console. Alternatively, he can cover the usage himself by resending the request as platform-paid, which means sending it without `billing_policy` so that his organization pays. The refused request itself costs him nothing. If he covers the usage, he should tell the florist for how long, for example through the end of the week.